**Switched off for the sandbox, still working there**

An engineer on a drone-mapping product wanted the build pipeline out of the sandbox workspace. He disabled the pipeline's federation rule for that workspace by hand, and the rule kept working there.

The rule, an `anthropic_federation_rule` in the Anthropic Terraform provider, had this setting:

```hcl
applies_to_all_workspaces = true
```

While that's `true`, the rule is enabled in every workspace, whatever its `workspace_ids` list contains. Enabling or disabling the rule in a workspace outside Terraform only edits the list. The same goes for creating or destroying an `anthropic_federation_rule_workspace`, the resource that otherwise enables a rule in one more workspace.

For the list to take effect, set `applies_to_all_workspaces` to `false` and set the rule's own `workspace_id` in the same apply. The rule is then enabled only in the workspaces on `workspace_ids`.